**A move to a new network, and two possible lists**

Grace moved her company's self-hosted Agent Proxy for Claude Code to a different network, which changed its outbound address. Heartbeats are now refused with status 401 or 403. She runs `claude self-hosted-agent-proxy doctor` as the proxy's account, and the `API:` line fails over an address.

Two separate lists can be responsible, and the message shows which one.

If the line reports an address that the environment doesn't allow, the environment's address list, `allowed_source_cidrs`, is the cause. Grace asks the organization admin who set that list to add the proxy's outbound address.

If the line reports an IP address outside the organization's `allowed range`, the organization's IP allowlist is the cause, and the proxy's outbound address has to be added there.